**The `protocolEra` setting (MCP Inspector)**

`protocolEra` is the per-server value that tells the MCP Inspector how to treat a Model Context Protocol server with respect to the 2026-07-28 revision. It accepts three values: `legacy`, `auto` and `modern`. Legacy refers to MCP before that revision, and modern refers to MCP as of it. In the Inspector's web client the value is chosen under **Server Settings**. In a catalog or config file it is written as the `protocolEra` field of the server.